A data scientist, Tomasz, has a build script that downloads a tarball of a public open-source project from `codeload.github.com`. It runs anywhere else, but in his Claude Code cloud session it gets a 403 whose message starts with `GitHub access to` and contains `is not enabled for this session`. Since the project is public, he doesn't see why permission matters.

The cause is the repository scope of the GitHub proxy, which handles GitHub operations in Anthropic-hosted environments. The proxy serves GitHub API requests for the repositories attached to the session, and an API request for any other repository gets this 403. Source archives follow the same rule: one fetched over a `github.com/{owner}/{repo}/archive/` or `codeload.github.com` URL is refused when the repository isn't attached, even a public one. Tomasz's download needs that repository attached to the session.